Which Anthropic-defined tools cannot be declared in Go with nothing between the braces? Only the tool-search pair. When a code reviewer scans Anthropic Go SDK code, a bare `{}` is fine on web search, bash, text editor or code execution, but on tool search it leaves a string enum `Type` unset that the developer must fill in. The two structs to check are `ToolSearchToolRegex20251119Param` and `ToolSearchToolBm25_20251119Param`.

```go
&anthropic.WebSearchTool20260318Param{} // complete as written

&anthropic.ToolSearchToolRegex20251119Param{ // Type is required
    Type: anthropic.ToolSearchToolRegex20251119TypeToolSearchToolRegex20251119,
}
```